**How to build a prefix check test that can fail (Claude API, preserved thinking)**

Preserved thinking ties each `thinking` block to the content that came before it, and the prefix check rejects a block when that content changes. A test for such changes earns trust only after you have watched it catch one. Run these steps through your own code.

1. Pick a model with preserved thinking, such as `claude-opus-5-6`. On each request of the session, send the beta header `thinking-binding-controls-2026-08-01` and this setting:

```json
{
  "thinking": {
    "type": "adaptive",
    "block_binding": {
      "prefix_mismatch_behavior": "drop_block"
    }
  }
}
```

2. Choose prompts hard enough to make Claude think, and confirm that the first response contains a `thinking` block. Adaptive thinking allows a skip on an easy prompt, and on any turn, so the numbers of blocks and entries can come out lower than you expect.
3. Make the failure condition narrow: an entry in the response's `input_transformations` array whose `reason` is `prefix_binding_mismatch`. Demanding an empty array gives false alarms after a model switch, when `model_binding_mismatch` or `organization_binding_mismatch` entries are expected.
4. Break the prefix deliberately. A simple way is to add a `system` prompt to the third request and to no other.
5. Confirm that `input_transformations` names the thinking blocks positioned after the change. An empty list at this point calls for a look at the history, to verify that it holds a thinking block at all.

Swapping `"drop_block"` for `"error"` changes the result of step 4: the third request then receives the 400 error that says "The block is bound to a different conversation".